**Returning members to an earlier plugin version**

If a new release of an organization-owned Claude Enterprise plugin misbehaves, you can put members back on a previous one. Each upload creates an immutable version, so a rollback only changes which version is delivered. Moving ahead again later uses the identical step with a newer version. In the Plugins API, send `POST /v1/organizations/plugins/{plugin_id}` and give the earlier version as `served_version_id`. The request leaves the plugin permanently pinned, with `served_version_pinned` set to `true`.